Decide on a spending ceiling before a Claude Managed Agents session begins, because creation is the only moment when one can be added. The ceiling is hard, list-priced and limited to US dollars. In cURL it is the `budget` field of the create-session body, under the `managed-agents-2026-04-01` beta.

```bash
curl -X POST https://api.anthropic.com/v1/sessions \
  -H "Content-Type: application/json" \
  -H "x-api-key: $ANTHROPIC_API_KEY" \
  -H "anthropic-version: 2026-10-21" \
  -H "anthropic-beta: managed-agents-2026-04-01" \
  -d '{
    "agent": { "type": "agent", "id": "agent_abc123" },
    "environment_id": "env_abc123",
    "async_tools": { "type": "enabled" },
    "budget": {
      "type": "limit",
      "max_list_cost": { "amount": "2500", "currency": "USD" }
    }
  }'
```

Here `"2500"` counts cents and sets the ceiling at $25.00.